**Why reported output tokens can be higher than the limit you set**

A Claude Messages API response may show a `usage.output_tokens` figure above the token limit in the request. This can happen when the request uses server tools, which can lead to several calls to the model within that single request. The limit is enforced per model call, so the total across calls may pass it. The per-call limit in question is the `max_tokens` body parameter of `POST /v1/messages`.